**Worked example: adapting the Data analyst archetype in launch-your-agent**

Suppose a founder who runs an online shop types `/launch-your-agent` in Claude Code and says she wants to understand her order exports. The skill, published by Anthropic for building on Claude Managed Agents, draws on its reference file `examples-bank.md` to suggest a starting point.

**Step 1: match an archetype.** Her request fits "Data analyst", which is based on the data_analyst_agent cookbook. The v0, or version to build today, accepts a CSV or export and returns a narrative HTML report with charts that covers what's interesting and what changed.

**Step 2: personalize within the rule.** The bank lets Claude change three things:

1. It fills the name/company/product slots with her shop's details.
2. It writes one sentence of domain context, such as a note that each row is a customer order.
3. It sets the output format.

Nothing else is reworked, because the underlying config shape comes from the cookbook or doc behind the archetype, which here is data_analyst_agent.

**Step 3: note the next directions.** The bank lists three for this archetype. The agent could run as a weekly scheduled deployment against a fresh export. It could live in Slack via the slack_data_bot pattern. Her own app could also embed the report.

**A reference for the launch itself.** The bank describes the Claude Managed Agents Quickstart as the minimal four-call launch, and it notes that the Quickstart also points to a command inside Claude Code:

```
/claude-api managed-agents-onboard
```

The bank was collected on 2026-06-14 and states that live sources win over it.